**Planning scenario: one travel product, two consistency problems with Claude**

A small travel company plans two features on Claude. The first runs every night over thousands of hotel reviews: it pulls out complaints, sorts them by topic, rates their severity and drafts a note for each hotel manager. The second is a chat concierge named Marlow who talks with guests.

The first draft of the nightly job puts all four steps into one long prompt. For a complex task whose output has to stay uniform, the better structure is prompt chaining, in which the large prompt gives way to several prompts and each one owns a smaller, consistent subtask. The team's plan becomes:

1. Extract the complaints from a review.
2. Assign each complaint a topic.
3. Rate the severity of each complaint.
4. Draft the note to the manager.

Chaining targets inconsistency errors in workflows that run at scale, and a job over thousands of reviews is such a workflow. Those errors go down because no prompt in the chain is asked to do more than one subtask.

Marlow raises a different question: whether the concierge is the same character from one guest to the next. Keeping Claude in character is also one of the prompting techniques for consistent output, and it is meant for role-based applications like this one. A steady character takes deliberate prompting.

Part of that work is preparing Claude for situations in advance. The team lists what guests commonly bring up, such as a late checkout request, a noise complaint or a question about nearby restaurants, and writes next to each item the response that Marlow is expected to give. Including that list in the prompts lets Claude handle a wide range of situations without breaking character.